Most try-on images arrive without any extra cost in a clothing retailer's styling chat, but now and then delivering one causes part of the conversation to be processed uncached. The images come from an async tool on the Claude Messages API: the call gets `status: "running"` first, and the finished image details follow as a late result.

A late result goes at the end of `messages`, so it usually changes nothing in the prompt cache. Two cases differ:

- After an empty response, or a response that the app left out of `messages`, the late result can invalidate the cache from the previous result on.
- Right after a response that ends at a `compaction` block, it can invalidate the cache from the call's latest result before that block on.

The developer compares each cache miss with the response that came just before it.